# The List organization users endpoint of the Claude Compliance API

The Claude Compliance API answers the question "who belongs to this organization now?" with one read call, named List organization users:

```
GET /v1/compliance/organizations/{org_uuid}/users
```

It returns the current user members of one organization. The organization is chosen by the single path parameter, `org_uuid`, a string that holds the organization's UUID.

A successful response is a JSON object with three top-level fields. The `data` field is an array with one object per member. The boolean `has_more` states whether further records exist beyond the result set just returned. The `next_page` field holds a string token for fetching the following page, or null.

```json
{
  "data": [
    {
      "id": "user_01WxYzAbCdEfGhJkMnPqRsTu",
      "created_at": "2025-03-12T18:22:41.123456Z",
      "email": "jane.doe@example.com",
      "full_name": "Jane Doe",
      "organization_role": "admin"
    }
  ],
  "has_more": true,
  "next_page": "cGFnZV90b2tlbl9leGFtcGxlXzE3MzQ1Njc4OTA="
}
```

Each member object carries five fields. `id` is the user identifier, given as a tagged ID such as `user_01WxYzAbCdEfGhJkMnPqRsTu`. `created_at` is a timestamp for the creation of the user's account. `email` and `full_name` give the user's current email address and current full name. `organization_role` names the built-in role that the user holds in the organization.

The order of `data` is defined: members are sorted by the date on which they joined the organization, ascending, so the earliest joiners come first. In the response above, `has_more` is `true`, so Jane Doe is not the last member and more records remain to be fetched.